A promotion, a stockout or a one-time event in last year's sales can produce a seasonal multiplier that has little to do with the actual season, and very large or very small multipliers usually have such a cause. For that reason, 3x and 0.3x act as boundaries: a factor higher than 3x or lower than 0.3x goes in front of the business owner instead of being used silently. Claude receives this instruction from inventory-planner, a skill in Anthropic's Small Business plugin.